The command `claude --cloud` starts a Claude Code cloud session from the terminal. A cloud session runs Claude Code on cloud infrastructure and works with code from GitHub repositories.

```
claude --cloud
```

The terminal is one of four starting points. The other three are Claude Desktop, Claude Code on the web at claude.ai/code, and Claude Mobile.